**Schema sketch: storing Claude web search activity in three tables**

An application that streams Claude Messages API responses with web search can record each search for later display. The layout below maps columns to stream events, using values from Anthropic's New York weather example on `claude-opus-5-6`.

*Table `searches`.* One row represents one call. A search occupies two adjacent content blocks: first a `server_tool_use` block named `web_search`, then a `web_search_tool_result` block. The call's `id`, such as `srvtoolu_014hJH82Qum7Td6UV8gDXThB`, makes a natural key, because the result block repeats it as `tool_use_id`.

*Table `results`.* One row represents one object of type `web_search_result`, linked to `searches` through `tool_use_id`.

| Column | Note from the example |
|---|---|
| `title` | A page title about New York City weather in May 2025 |
| `url` | `https://world-weather.info/forecast/usa/new_york/may-2025/` |
| `encrypted_content` | An encoded string |
| `page_age` | `null`, so the column must be nullable |

*Table `usage`.* One row represents one response and is filled from the `message_delta` event near the end of the stream:

```json
{"input_tokens":10682,"cache_creation_input_tokens":0,"cache_read_input_tokens":0,"output_tokens":510,"server_tool_use":{"web_search_requests":1}}
```

The nested `web_search_requests` value is the number of searches made, and it can be compared with the rows written to `searches`.

*When to write each row.* The two search blocks deliver data at different moments. The call's input trickles in over `content_block_delta` events, so its query column is ready only once the block's `content_block_stop` arrives. The result block needs no waiting: the `content` array comes inside `content_block_start`, no deltas follow, and the next event for that block closes it. Rows for `results` can be inserted from the start event.